Sora 2 Image-to-Video (`sora2-i2v`) is an opt-in model in the QuickDesign skill from the anthropics/claude-plugins-community repository. The skill tells Claude to choose it in only two situations. In the first, the user explicitly opts in for audio quality, for example by saying "Sora 2", "use Sora" or "Sora kalitesi". In the second, the brief calls for a "cinematic single-shot" and is not multi-segment UGC, meaning user-generated-content-style video assembled from several cuts.